Frontmatter requirements for `SKILL.md`, the top-level file of a custom Agent Skill on the Claude API, cover two YAML fields. `name` allows up to 64 characters drawn only from lowercase letters, numbers and hyphens, and it cannot use the reserved words `anthropic` or `claude`. `description` cannot be empty and stops at 1,024 characters. Neither field may contain XML tags. A value such as `q3-budget-model` satisfies the `name` rules.